Every invoice at Priya's software company carries a consecutive number, and as internal audit lead she wants her sample to touch the whole year evenly instead of clustering in a few months.

Systematic selection fits, according to the audit-support skill in Anthropic's finance plugin, which lives in the knowledge-work-plugins repository and supports SOX 404 control testing. The method takes every Nth item from a random starting point. The skill recommends it when the population is sequential and even coverage across the period is wanted, and it lists two advantages: even coverage across the population and simple execution.

One disadvantage comes with it. Periodic patterns in the population could bias the results. If a certain type of invoice recurs at a regular spacing in Priya's list, a fixed interval could keep landing on that type or keep missing it.